**Q: With `--load-connections 10 --load-concurrency 20` in the MCP Inspector, that's 20 calls in flight per connection, so 200 overall?**

**A:** No, it's 20 overall. When `--load-connections` opens several independent sessions, `--load-concurrency` and `--load-rate` are totals across all of them, not per-connection values. The workers are split as evenly as the counts allow, so your settings put two workers on each of the 10 connections. For 20 in flight on each, set `--load-concurrency 200`. The rate works the same way: `--load-rate` is the combined pace of every connection. Because workers are divided among connections, `--load-connections` can't exceed `--load-concurrency`. Multiple connections also require an HTTP or SSE server.